`client.beta.deployments` exposes four action methods for a scheduled deployment (an agent on a recurring cron schedule) in Claude Managed Agents. Each takes the deployment ID and corresponds to a `POST` on a subpath of `/v1/deployments/{deployment_id}`. The feature is in beta, and the SDK sets the `managed-agents-2026-04-01` header automatically for these calls. Of the four, `archive` is terminal: an archived deployment can no longer be modified. In the Python SDK:

```python
client.beta.deployments.pause(deployment.id)    # POST /v1/deployments/{deployment_id}/pause
client.beta.deployments.unpause(deployment.id)  # POST /v1/deployments/{deployment_id}/unpause
client.beta.deployments.run(deployment.id)      # POST /v1/deployments/{deployment_id}/run
client.beta.deployments.archive(deployment.id)  # POST /v1/deployments/{deployment_id}/archive
```